Asking the agent a question in the Python Claude Agent SDK happens inside a client context, with `options` holding the agent configuration:

```python
async with ClaudeSDKClient(options=options) as agent:
    await agent.query("What's the weather in Tokyo?")
    async for msg in agent.receive_response():
        print(msg)
```

Claude Managed Agents (beta) turns that exchange, and likewise an SDK `query(...)` call, into an exchange of events on a session. Before any event can flow, the session has to exist. Create it with `POST /v1/sessions` over HTTP, `ant beta:sessions create` on the command line, or `client.beta.sessions.create(...)` in Python.